# Arithmetic for a roster sync: 4,500 Claude Enterprise members and one rate limit

How many Admin API requests does it take to read 4,500 members of a Claude Enterprise organization? The answer depends on the page size.

Member lists, like invite lists, are paged by ID. A request takes `limit`, which defaults to 20 and can be as high as 1,000, plus at most one of `before_id` or `after_id`. The `first_id` and `last_id` fields of each response are used to move on, until `has_more` is `false`.

| `limit` | Requests for 4,500 members |
| --- | --- |
| 20 (default) | 225 |
| 100 | 45 |
| 1,000 (maximum) | 5 |

Admin API endpoints share a budget of 100 requests per minute for each organization, and anything over it gets 429 Too Many Requests. At the default size, 225 requests cannot fit in one minute. At the maximum, the sync spends 5 of the 100. Invite creation is outside this budget, with its own ceiling of 1,200 requests per hour.

With the Admin API key stored in `ANTHROPIC_API_KEY`, the Python SDK version reads members newest first:

```python
import anthropic

client = anthropic.Anthropic()

count = 0
for user in client.organization.users.list(limit=1000):
    print(f"{user.id}: {user.email} ({user.role})")
    count += 1
print(count)
```

The final line prints 4500, not 1000. Iterating makes the SDK fetch further pages, so its `limit` is a page size.

The table does not carry over to the `ant` CLI. There, `--limit` on a member or invite list is the total number of results, so a value of 1,000 yields 1,000 of the 4,500 members. On group and role lists, the same flag sets the page size.